**Model gateways and the `format` setting**

Of the five values that `inference.provider` can take in self-hosted Claude Managed Agents, four name a hosted service: `anthropic` (the Claude API), `bedrock`, `vertex` and `foundry`. The fifth, `gateway`, sends the server's model calls to your own model gateway. It comes with a second setting, `format`, and for a gateway the format decides part of the feature set.

The format that matters most is `anthropic-messages`. With it, a gateway supports both web tools once they are turned on. That matches `anthropic` and `foundry`, which also support `web_search` and `web_fetch`, and goes further than `vertex`, which supports `web_search` alone. A gateway in another format supports neither tool.

Fast mode, which an agent requests by setting `speed` to `"fast"`, splits along the same line. An `anthropic-messages` gateway shares the defaults of `anthropic`: the server accepts fast mode for Claude Fable 5.2, Claude Opus 5.5 and Claude Opus 5. Claude Opus 4.6 takes the setting yet runs at standard speed, and Claude Opus 4.8 is refused, mirroring the Claude API. In any other format, fast mode starts off, as it does on `bedrock`. You can enable it per model by setting `fast_supported` to `true` in the model's entry, provided that the provider serves that model in fast mode.

Async tools don't depend on format. They are available with `anthropic`, `bedrock`, `vertex` and `foundry`, but with `gateway` you leave out `async_tools` when creating a session (`asyncTools` in Java and PHP, `AsyncTools` in C# and Go). The same omission applies in AWS GovCloud.

Support can also vary by model and region, and missing features don't always raise errors, so check these points before adopting a gateway.